Gabriel wants to move Claude Code to the slower update track, but he likes the version he is running today. He worries that the switch will replace it with an older build.

Claude Code asks before that happens. When he changes **Auto-update channel** in `/config` from `"latest"` to `"stable"`, a prompt offers two choices: allow a downgrade, or stay on the current version. The question matters because the stable channel follows a version that is typically about one week old.

Choosing to stay makes Claude Code set `minimumVersion`, a settings key that keeps background auto-updates and `claude update` from installing any version below the one it names. Gabriel ends up on the stable channel without dropping to an earlier build. If he switches back to `"latest"` in `/config`, Claude Code clears `minimumVersion`.